**What the bash tool's session remembers**

With the bash tool (`bash_20250124`) on the Claude API, Claude requests shell commands and the developer's application executes them. The application does so in a single bash process that it keeps alive from one tool call to the next. Because that process stays up, three kinds of state carry over: the working directory, the environment variables, and any files that a command has created. Each new command finds them as the earlier commands left them.